`inference.provider` with the value `gateway` stops risk detection checks on a self-hosted Claude Managed Agents server, and it isn't the only setup that can do so. The risk detection page reports the problem as "Last check couldn't start". Where an earlier check did complete, the label is **Failed** instead, and its tooltip can say that the server's setup stopped the check. In both cases, the server log is where the reason is recorded.